# Code review: a wrapper for a Claude Code self-hosted runner

The script below was proposed as the `--exec-path` wrapper for a self-hosted environment (public beta, Team and Enterprise plans). The runner is newer than v2.1.281 and starts this wrapper in place of Claude Code.

```bash
#!/bin/bash
set -ux
sh -c "echo '$CLAUDE_RUNNER_CLIENT_PLATFORM' >> /var/log/platforms.log"
"$CLAUDE_RUNNER_CLAUDE_BIN" "$@" --append-system-prompt-file /opt/team.md &
wait
```

**Remove `set -x`.** On a non-zero exit of the wrapper or the Claude Code child, the runner posts the last lines of stderr to the session, where its user reads them, and prints them in its own log. Secrets must stay off stderr. Redirecting stderr has a cost: sessions run, but failures are reported with only the exit code.

**Add a default.** `CLAUDE_RUNNER_CLIENT_PLATFORM` can be unset, and `set -u` then halts Bash with `unbound variable`. So can `CCR_SESSION_ACCOUNT_EMAIL`, `CLAUDE_CODE_RUNNER_FORWARDER_ORIGIN`, `CLAUDE_CODE_REMOTE_SLACK_THREAD_URL`, `CLAUDE_CODE_REMOTE_SLACK_THREAD_TS`, and `CLAUDE_CODE_REMOTE_SLACK_CHANNEL_ID`.

**Stop substituting into `sh -c`.** The value is pasted into the string that gets executed, and the inner quotes don't make that acceptable. The string should reference the variable. `eval` falls under the same rule.

**Drop the extra file flag.** From v2.1.281, a prompt file flag takes one value and the last occurrence wins, so `/opt/team.md` replaces the server's appended instructions. Move the text into the runner image's `CLAUDE.md`, which is seeded into every session's user-level config.

**Drop the bare `&`.** It severs stdin, so calls using the OAuth token fail with `401 authentication_error` once the initial token expires after roughly 30 minutes.

```bash
#!/bin/bash
set -u
sh -c 'echo "${CLAUDE_RUNNER_CLIENT_PLATFORM:-}" >> /var/log/platforms.log'
exec "$CLAUDE_RUNNER_CLAUDE_BIN" "$@"
```